A dashboard builder fills in a zero whenever an organization has no cost row. The legal office now shows $0 for the quarter, though its staff say they work in Claude daily.

Her dashboard reads the Claude for Government Analytics API with a tenant usage key (beta), which reports usage and estimated cost across organizations. An organization can be excluded from these keys by its own **Config** settings, and an excluded organization's usage isn't in `data`. A missing row therefore doesn't mean zero for it.

The response's `organizations` list shows the difference. For an excluded organization, `included` is `false`, and `excluded_because` names the setting responsible: `tenant_usage_keys_off` or `analytics_api_off`. Before writing a zero, her code should check `included`, and show the organization as excluded when the value is `false`.